**Augment Code picked Claude mainly on price, right?**

Price is not among the reasons that Anthropic's case study gives. It says Augment Code tested multiple AI models and then selected Claude on Google Cloud for three main reasons. The first was Claude's code understanding capabilities, which Augment found particularly valuable. The second was security: Augment's own access verification, its certification and Google Cloud's infrastructure together help protect customer data. The third was infrastructure reliability, which CTO Igor Ostrovsky attributed to the stability of Google's core cloud services.